**How precise does the dollar figure need to be when I ask to run a timing test?**

*I keep delaying the request because I can't give finance an exact number.*

A figure labeled "estimated" is an acceptable first answer, so there is no need to wait. To estimate the cost of a Claude API latency test, you need two inputs. The first is token counts, which come from the application's logs or from its code. The second is the current published pricing, fetched fresh instead of recalled. Combine them for the run you have in mind, state the expected cost, and get approval before anything billed starts, since timing a change spends real API money.